To see saved patents from inside the assistant, a user can request a listing of their organization's Workspace patents or a listing of their Patent Vault. Both are read-only operations, and results are scoped to the user's organization. The two listings are part of the Patlytics connector, a prior art, claims and portfolio search plugin in the Claude marketplace.